**Three routes for getting a picture into a Claude request**

Inline data, a web link, and an earlier upload are the three routes by which a picture can reach Claude in a Messages API call. An application that holds the raw bytes can encode them and send them inline. One that knows the picture's address can pass the link. One that has already stored the picture with the Files API can point to that upload. The matching source types, set in the image block's `source` object, are named `base64`, `url`, and `file`, in that order.